The quality checklist of the `/comps` command in Anthropic's anthropics/financial-services repository sets three spreadsheet conventions for the Excel comparable company analysis. Formulas must reference cells and contain no hardcoded values. Each hardcoded input needs a cell comment that gives its source. Color separates the two kinds of cell, with blue for inputs and black for formulas.

```
- [ ] All formulas reference cells (no hardcoded values)
- [ ] Cell comments on all hardcoded inputs with sources
- [ ] Blue = inputs, Black = formulas
```